On her first day with a company laptop, Hannah wants to know whether Claude Code will accept mods at all before she spends an evening writing one. Her plan is to install a random mod and see what happens.

A single shell command answers most of it, with nothing installed and no session started. She runs it from a directory that doesn't hold a mod:

```bash
claude plugin test
```

If the message includes `no hooks module to load`, mods can load. The command simply found no mod to test in that directory.

One restriction escapes this check. An organization can set `allowManagedModsOnly`, which allows only the organization's own mods, and `claude plugin test` doesn't report it. If Hannah's employer uses that setting, Claude Code refuses a mod she installs herself, and a message says why.